**Q: How do I tell whether an Agent Skill makes Claude better at a task than it was with no Skill at all?**

Compare against a baseline. That comparison is part of evaluation-driven development, a five-step process for authoring Agent Skills:

1. **Identify gaps.** Give Claude representative tasks without a Skill, and document specific failures or missing context.
2. **Create evaluations.** Build three scenarios that test those gaps.
3. **Establish a baseline.** Measure how Claude performs without the Skill.
4. **Write minimal instructions.** Add just enough content to address the gaps and pass the evaluations.
5. **Iterate.** Run the evaluations, compare the results with the baseline, and refine.

Step 3 gives you the no-Skill measurement, and step 5 compares against it. No built-in way to run these evaluations currently exists, though you can create your own system.